**Regex tool search for Claude in Java**

*What's the exact line for turning on tool search in the Anthropic Java SDK? Beta or not?*

Tool search is non-beta in the Claude API Java SDK. Import `ToolSearchToolRegex20251119` from `com.anthropic.models.messages`, add it to your request builder, and send the request with `client.messages()`:

```java
.addTool(ToolSearchToolRegex20251119.builder()
    .type(ToolSearchToolRegex20251119.Type.TOOL_SEARCH_TOOL_REGEX_20251119)
    .build())
```

Notice the `.type(...)` call between `builder()` and `build()`. Its argument is the constant `TOOL_SEARCH_TOOL_REGEX_20251119` from the class's nested `Type`, and the date `20251119` matches the one in the class name. Use the `MessageCreateParams` from the same non-beta package.